**`input.command` in a bash `tool_use` block**

`input.command` is the field of a Claude Messages API response from which an application reads the shell command that Claude wants run with the bash tool. It sits inside a `tool_use` block whose `name` is `bash`. The response has `stop_reason` set to `"tool_use"`, and a `text` block can come before the call, as in this excerpt from `claude-opus-5-6`:

```json
{
  "model": "claude-opus-5-6",
  "stop_reason": "tool_use",
  "content": [
    {"type": "text", "text": "I'll list all Python files in the current directory for you."},
    {"type": "tool_use", "id": "toolu_01A09q90qw90lq917835lq9", "name": "bash", "input": {"command": "ls *.py"}}
  ]
}
```